**True or false: creating Developer API keys in the Claude Console**

A Developer API key is the secret sent with requests to Claude. Judge each statement before reading its answer.

**"Turning off Allow creating new API keys in default workspace blocks new keys everywhere."**
False. That setting affects only keys scoped to the default workspace. The organization-wide control is **Allow creating new API keys**. An organization admin manages both on the Security page, `platform.claude.com/settings/security`.

**"An organization developer must be added to the default workspace before creating a key there."**
False. The default workspace has no member list. Organization developers and admins can create personal keys (which act as their creator) and workspace keys in it.

**"A Workspace Limited Developer can create a legacy workspace key."**
True, inside that workspace. The same goes for a Workspace Developer or Workspace Admin. Organization admins count as Workspace Admin in every workspace.

**"The organization user role rules out creating any key."**
False. A person with that role can create one in a workspace where they are a Workspace Developer, Workspace Limited Developer, or Workspace Admin. They click **Create key** on the API keys page, choose **Somewhere else** if other connection options appear first, and set **Scope** to that workspace.

**"If Create key is disabled, an organization admin can help in more than one way."**
True. Whether the button is disabled or missing, or the Console reports a lack of permission, the admin has three options: change your role, change the key creation settings, or create a service account key (one that acts as a service account) for your workload.